`max_tokens` and the configured context window are the two limits to verify so that no case in a Claude API eval gets clipped. The verification takes the longest prompt in the case set and the longest plausible correct answer and compares them against those limits. It matters because truncation is easily misread as the model choosing to stop. A response that does get cut off has to surface as `status: truncated` and not as a wrong answer.